Marking an information-only security control as Reviewed on the Security posture page produces `completed` in the Activity Feed of Anthropic's Compliance API, the same string that Completed produces. Choosing Accepted risk produces `accepted_risk`, and attesting a control as Failed produces `control_failed`. These strings appear in the `status` field of the `org_security_control_attestation_updated` activity. Clearing an attestation leaves no value to report, so the field is absent from that activity.